At a custom T-shirt print shop, the developer shut down the containers that linked Claude to the order queue, yet `docker compose ls -a` still lists a second project, `shirts-test`, from the same directory.

Stopping a Claude Enterprise MCP tunnel on Docker Compose starts in the install's deployment directory, with a command that stops the tunnel client and removes the containers:

```bash
docker compose stop tunnel-client && docker compose down
```

Any other project from that directory needs the same command, with `-p <name>` placed after both uses of `docker compose`:

```bash
docker compose -p shirts-test stop tunnel-client && docker compose -p shirts-test down
```

One more item lives outside the containers. If the install has a daily renewal on the host's schedule, the developer removes that entry too. Every other install of the tunnel stack has to be stopped as well.